**Q: We get these long, messy Slack threads where sales wants some customer-facing doc. Has anyone actually turned one into something usable with Claude, and how long did it take?**

Hema Thanki of Anthropic's product marketing team did so in about 45 minutes, according to an Anthropic article dated August 28, 2026. During a feature launch, a sales rep asked for non-technical collateral explaining how the feature works to customers and prospects. The Slack thread that followed ran to more than 15 messages, with several people adding suggestions or further asks. Thanki used Claude Tag, which lets you tag @Claude in a Slack thread, and went back and forth with Claude for a total of four versions. She then shared the review-ready document with the feature's product lead for review.